**Which context covers a given Claude Code screen**

Rebinding keys for one Claude Code screen requires its keybinding context name. Fullscreen scrolling and text selection use `Scroll`; the agent view from `claude agents` uses `Agents`. The diff viewer is `DiffDialog`, and the open diff panel is `DiffPanel`. Effort level in the model picker is `ModelPicker`, while the `/effort` slider is `EffortSlider`. Picking messages to rewind or summarize is `MessageSelector`. Footer indicators (tasks, teams, diff, artifacts) are `Footer`, image attachments in select dialogs are `Attachments`, and generic lists are `Select`. Settings, tab navigation, help, themes and plugins map to `Settings`, `Tabs`, `Help`, `ThemePicker` and `Plugin`.